An engineer maintaining a podcast transcript summarizer needs the identifier of the built-in space where the team's earliest Claude API key lives. Nobody wrote it down, because nobody created that space.

It is the default workspace, which every Claude Platform organization has. Workspaces organize API usage, and this one has a `wrkspc_` ID like the rest. There are two handy places to read it. API responses for the default workspace carry the ID in the `anthropic-workspace-id` response header. For a Developer API key scoped to the default workspace, the key's `scope` field carries the ID too.

With the value in hand, the engineer can pass it to the Get Workspace and Update Workspace endpoints, which both accept it. One update will fail: Update Workspace rejects a new name for the default workspace, so relabeling it "Summarizer" is not possible.